Farid, a support engineer, installed a Claude Code plugin from his terminal, and the summary said it was active. The part that depends on the plugin's included server still did nothing, so he considered reinstalling.

The end of the install summary explains the state. `Plugin is now active.` means the plugin is usable in the current session. When that line is followed by a note starting `Its bundled MCP server needs`, the plugin is active but the MCP server shipped with it can't start until its options are set.

What Farid is missing is configuration. He runs `/plugin`, goes to the **Installed** tab, selects the plugin, and chooses **Configure** to set the options. Had the summary shown `Plugin is now active.` with no such note, he could have typed `/` right away and looked for the plugin's skills.